**Reorganizing a memory store with the Claude API**

When a memory store needs to be reorganized using what happened in past sessions, the Claude API handles it with an asynchronous job. That job takes in the memory store and the earlier sessions, and its product is a reorganized version of the store. The job is called a dream, it is represented by the `BetaDream` object, and it belongs to the Dreams API, a research-preview API whose shapes are still volatile.